**Minimum Claude Code version for mods**

Version 2.1.287 is the earliest Claude Code release to use when you make a mod, and any later version also qualifies. A mod is a plugin with an entry file, the hooks module, whose functions Claude Code calls on events. To find out whether your installation meets the requirement, open your shell and run `claude --version`, then compare the result with v2.1.287.